"Why did nobody get paged?" asks the lead of a hotel concierge assistant built on Claude Managed Agents. A stored credential had failed to refresh, and the server has a code branch for exactly that case. The logs show plenty of notifications about idle sessions and none about the credential.

The cause is the subscription list. A Managed Agents webhook endpoint, the HTTPS URL that Anthropic POSTs to on state changes, subscribes per `data.type`, the field that names the kind of event. It receives only the types it is subscribed to. This endpoint was subscribed to `session.status_idled` alone, so the branch for `vault_credential.refresh_failed` never had an event to handle.

Endpoints and their event types are set up in the Console under Manage -> Webhooks, with no management API yet. The endpoint needs a subscription to both types, matching what the handler switches on.